Design documents pile up on the desk of an application security analyst, each needing a read for weaknesses before the project starts. She asks whether anyone has automated this first pass, and with what method.

Anthropic did, according to Deputy CISO Jason Clinton's July 21, 2026 article on securing its software development lifecycle. One of its first security automations ever was a simple web application for the PSR, or project security review, powered by Claude Opus.

The application ingested a project design document and analyzed it against the MITRE ATT&CK framework. From that analysis it identified potential vulnerabilities and suggested mitigations. It belongs to the Plan stage, because a PSR was originally designed to catch security issues before coding begins. Clinton adds that Anthropic later enhanced the system significantly by connecting it to an internal knowledge index.